**Getting a reasoned true or false verdict on a RAG answer**

To decide whether an answer from a retrieval augmented generation (RAG) pipeline matches its reference answer, a second model can read both and return its reasoning along with a verdict. An outer `<content>` element holds an `<explanation>` with that reasoning and an `<is_correct>` value of `true` or `false`:

```
<content>
<explanation>The Generated Answer is incorrect because ...</explanation>
<is_correct>false</is_correct>
</content>
```

This is the output format of the Claude judge model in the Claude Cookbook's RAG guide of July 2, 2024, which calls the two texts Generated Answer and Correct Answer. Claude 3.5 Sonnet filled the judge role when the run was recorded.